For a blind taste test of greeting-card verses, a stationery shop's developer wants one model from each Claude family, all at plain version 5. A Python loop joins each family name to the number 5, and it covers Haiku along with the rest.

Only four current families have a plain version 5 model: `claude-fable-5`, `claude-mythos-5`, `claude-opus-5` and `claude-sonnet-5`. Each is Active with a 1M context window and 128K max output, and `claude-mythos-5` is for verified organizations only. No current Haiku has plain version 5; the 5-series Haiku is Claude Haiku 5.5, `claude-haiku-5-5`. Constructed IDs that are incorrect cause API errors, so an explicit list replaces the loop. For a shop that is not verified:

```python
MODELS = [
    "claude-fable-5",
    "claude-opus-5",
    "claude-sonnet-5",
    "claude-haiku-5-5",
]
```